# How to resume a stopped /math-proof:siege run

`/math-proof:siege` is a skill in the math-proof plugin for Claude Code. It works on one hard mathematics problem in rounds of judge and worker sub-agents, and it keeps its files in a run directory, DIR, which defaults to `./math-proof-run`.

**1. Give the original command line again in the same directory.** An existing DIR/state.md tells the skill that this is a resume.

**2. Let the skill compare problems.** It checks DIR/problem.md against the problem you supplied, ignoring differences in whitespace and line endings for text and using `cmp` for a file. If they differ, it says that DIR holds a run on a different problem and stops.

**3. Expect a stop if the run is complete.** When state.md records "phase: finished", the skill tells you where DIR/proof.md is, and DIR/result-so-far.md if that exists. In both stopping cases it points out that `DIR=<another directory>` gives a fresh run.

**4. Do not count on changing settings.** The seven settings recorded in state.md govern a resumed run. If your message gives different values, you get a one-line notice and the run continues.

**5. The run picks up at the recorded phase.** Steps whose output files exist are never redone, and problem.md is never rewritten.

**6. An interrupted wave is completed rather than restarted.** A wave is the batch of workers answering a round's queries (self-contained questions). The skill first runs the `answers` command of its bookkeeping script, ledger.py, on that wave's query stems. Workers are then launched only for the queries the script does not report answered. This launch counts as the wave's first, so the single re-run that every wave gets is still to come.